**`--tool-arg` and very large integers (MCP Inspector CLI)**

`--tool-arg` passes `key=value` arguments to `tools/call` in the MCP Inspector CLI, and wherever it JSON-parses a value it refuses an integer past ±2^53. The CLI doesn't silently round such a number. There are two ways to send it as a string: declare the property a string in the tool's input schema, or quote the value so that the double quotes survive the shell.

```bash
--tool-arg id='"12345678901234567890"'
```